Curious how colleagues like their replies phrased, a developer at a board-game publisher built a small report from the instructions that members had saved. The December report covered everyone he expected. When he reran it in mid-January, instructions for several people were missing, and he started searching his parsing code for a bug.

The report reads from the user preferences endpoint of Anthropic's Compliance API, and that endpoint changed. On January 5, 2027, it began withholding some members' saved instructions. The endpoint was in beta at the time.

The word "some" matters for his diagnosis: the change didn't remove saved instructions for all members, which fits a report that is only partly filled. He should adjust the report so that it doesn't assume the endpoint returns every member's saved instructions, and so that a gap isn't counted as a member who saved nothing.